**Q: What do the curly-brace placeholders in the CAISey question templates stand for?**

A: The templates in `ask-caisey.md`, the file in Anthropic's Claude for Financial Advisors plugin that governs questions to CAISey (CAIS's assistant), use four placeholders:

- `{household}` is the subject of the question.
- `{since}` is the start of the read's window.
- `{fund}` is a fund's name as Claude was given it, with its share class where one was given.
- `{missing}` is the fields the first answer did not state, written in plain words.

The follow-up to an alternatives brief shows the last one in use: "For the same positions, please give {missing}. Please name the household you are answering about."